Two teammates on a warehouse-management assistant disagree in code review. The assistant has many functions, and they want Claude to look up definitions on demand. One teammate insists that the `bm25` option must be the replacement for the `regex` one. The other dislikes hard-coding dates.

The feature is the tool search tool on the Claude API, a server tool that runs on Anthropic's infrastructure and needs no beta header. Its two types, `tool_search_tool_regex_20251119` and `tool_search_tool_bm25_20251119`, are variants and not successive versions. They are two search algorithms released together, and neither supersedes the other, so the first teammate is mistaken.

The second teammate has an option too. The `type` value also accepts the undated aliases `tool_search_tool_regex` and `tool_search_tool_bm25`, which resolve to the latest dated version.